**Q: The quoting inside Claude Approvals conditions keeps tripping me up. Which names get quotes and which don't?**

A: The condition as a whole sits in double quotes in `.claude/approvals.yml`. Inside it, three things take single quotes: a login, a branch pattern, and a whole `!` item in a list of people, with the `!` inside the quotes. Three things take no quotes: a team, a `bot:` name, and a fact, as long as there is no `!` on it.

```yaml
if: "ANY pr/authors = [humans, '!acme/interns']"
```

```yaml
if: "ALL pr/authors = ['ana-acme', acme/payments]"
```

In the first line, the `!acme/interns` item is quoted as one piece. In the second, the login `ana-acme` is quoted and the team `acme/payments` is not. A branch pattern looks like `"pr/base = 'release/**'"`.